**Claude gets told when its access changes, so a detached Bundle is fully out of an ongoing session, right?**

Only the first half of that holds. When you detach a Bundle (a named set of access with optional instructions) from a Slack channel or workspace, Claude Tag does tell the sessions running there that their access changed. That notice is not a guarantee that everything the Bundle supplied is gone: a running session might keep the Bundle's plugins and its instructions. Plan for that possibility when you detach during a busy period. Separately, Claude keeps the Bundle's access if another attachment still covers the channel, such as a workspace attachment. This applies to the Claude Tag API, a beta for Claude Enterprise organizations only.